**Q: If MCP is stateless and every request stands alone, how does my client hear about things it didn't just ask for, like a server's tool list changing?**

The client calls `subscriptions/listen`. SEP-2575, the Final Model Context Protocol proposal created 2025-06-18, introduces this RPC so that a client can open a long-lived channel for notifications that fall outside the context of any specific request. It takes over from the previous HTTP GET endpoint and makes behavior consistent across HTTP and STDIO. The client names each notification type it wants when it opens the channel, for example `toolsListChanged`. SEP-2575 is kept as a historical record, so consult the current MCP specification for authoritative requirements.